A grocery delivery company has dropped its route-planning vendor, so Claude should stop calling that vendor from Slack. The offboarding script also needs to log exactly what it removed.

The vendor key is a credential in a Claude Tag Bundle, which holds secrets for outside services. The Claude Tag API (beta, Claude Enterprise organizations only) deletes it given the credential's `apc_` ID and the Bundle's `capp_` ID. In the Python SDK:

```python
import anthropic

client = anthropic.Anthropic()

deleted = client.beta.organization.claude_tag.bundles.credentials.delete(
    "apc_01SvpyRQK3nN6eH9uhRA7n1q",
    bundle_id="capp_011CZkZjLP1cWxj5EtMmdgbq",
)

print(deleted.bundle_credential_id)
```

The value to log is `bundle_credential_id`, the ID of the deleted credential. Other SDKs spell it differently: `bundleCredentialId` in Java, `bundleCredentialID` in PHP, and `BundleCredentialID` in C# and Go. This call works for credentials that aren't read-only, and the deletion can't be undone.